Jun, a backend developer with a personal Claude Max plan, talks through design ideas with Claude on his commute. Being the sort who likes to know how systems work, he asks what happens to the audio on its way to Anthropic and who can listen to it afterwards.

Voice recordings shared with Anthropic are encrypted while they travel from the Claude app to Anthropic's servers. Once saved, each recording, and its transcript, is encrypted with its own key. Access is denied by default: only approved people and systems can open a recording, and each access is logged. This covers voice mode and dictation audio that Jun chooses to share; sharing is off unless he turns it on. It's currently available only in Claude for iOS and Android, on Free, Pro, Max, and Ultra plans.